**Parameters that `SELF_HOSTED_AGENT_PROXY_REDACT_QUERY_KEYS` can't list**

`SELF_HOSTED_AGENT_PROXY_REDACT_QUERY_KEYS` is the environment variable that tells Claude Code's self-hosted Agent Proxy which query parameters to mask, on a best-effort basis, in the checks it sends to Anthropic. Four names aren't allowed in it: `x-id`, `uploadType`, `alt`, and `predefinedAcl`. The proxy refuses to start if the list contains any of them, in any letter case.